A sysadmin editing a multi-line prompt in Claude Code prefers to mark a stretch of text first and act on it afterwards, without reaching for the mouse. Visual mode, part of Claude Code's vim editor mode (`/config` → Editor mode), works this way.

From NORMAL mode, `v` starts a character-wise selection and `V` starts a line-wise one. Motions such as `w` (next word) or `j` (down) extend the selection, and operators such as `d` or `y` act on it directly. While selecting, `v` and `V` toggle between the two kinds or exit visual mode, so a character-wise selection can become line-wise without starting over.

One habit from his desktop editor doesn't carry over. Block-wise visual mode with `Ctrl+V` is not supported in Claude Code, so he can't select a column of text that way.